Marta maintains the build scripts for a small game studio. She wants her own shell logic to look at what Claude is about to do in Claude Code, then refuse it, ask her, or wave it through at the moment the call happens.

Claude Code hooks fit this need. A hook is a custom shell command that you register so it can evaluate permissions at runtime. The kind Marta wants is a PreToolUse hook, which runs before the permission prompt appears. Its output can produce three results: deny the tool call, force a prompt, or skip the prompt and let the call proceed.

Two limits apply. Calls to the `EndConversation` tool skip PreToolUse hooks, so her script never evaluates them. Her hook's approval also doesn't bypass permission rules, so matching deny and ask rules still take effect.